Dimitri Masin of Gradient Labs set out a vision for AI in customer support in Anthropic's case study on the company. "AI handles the repetitive and often tedious aspects of customer support, freeing human agents to focus on more complex issues and providing exceptional, above-and-beyond service, similar to the early days of Monzo," he said. Gradient Labs builds a Claude-powered support platform for financial institutions.